**Can't find the Tunnel OAuth configuration toggle**

*Owner here. Our tunneled MCP server already has a connector in claude.ai. Where is this switch?*

It appears while you add a connector, so the existing one has to go. In Claude Enterprise:

1. Open **Organization settings > Connectors** and remove the server's current connector. Each member then has to connect again.
2. Click **Add** or **Add connector**, pick the custom connector option, and choose **Web** if a type is requested.
3. Enter the URL, check or enter the name, and choose the authentication settings.
4. Open **Advanced** if the dialog shows it. With OAuth as the **Sign-in method**, turn on **Tunnel OAuth configuration** under **OAuth client**.
5. Enter the values and any client ID, and click **Add**.

The values can't be edited afterward.